Between semesters, a university course-catalog chatbot is shut down for a rebuild, and its developer wants a switch that cuts Claude off from the stored data yet can be flipped back. Her first draft deletes the encryption key and recreates it later.

That draft would lose the data. With customer-managed encryption keys (CMEK), where the key lives in your key management service (KMS), deletion leaves data that Anthropic can't recover.

The reversible option is to disable the key or revoke Anthropic's access to it. The key moves from In use to Unavailable, where requests fail; the change can take up to 1 hour to apply. Re-enabling the key or restoring access returns it to In use and brings back access to the data.

Two limits remain: requests that failed in the meantime aren't retried, and retention periods aren't paused while the key is disabled.